**Q: `/demand-draft` in claude-for-legal's litigation-legal plugin: what makes it suggest opening a matter?**

Its materiality heuristic, the rule that sets the default on whether a demand becomes a tracked matter, defaults to yes if any one of three conditions holds:

- The demand type is `cease-desist`, `breach-cure`, `employment-separation` or `preservation`.
- The dollar value of the desired outcome is at or above the medium-severity band set in `~/.claude/plugins/config/claude-for-legal/litigation-legal/CLAUDE.md`.
- The counterparty is a customer, a competitor or a frequent adversary according to the landscape, the plugin's picture of your disputes.

A single condition is enough, so a `preservation` demand defaults to yes whatever its dollar value. When none of the three applies, the default is no.